"We never told it what to remember, so what goes into the recap?" asks a reviewer looking at a home-renovation planning agent whose long history gets condensed automatically.

The agent uses threshold compaction (Claude Messages API, beta header `compact-2026-01-12`), and its edit has no `instructions` field:

```python
context_management={"edits": [{"type": "compact_20260112"}]},
```

In that case Claude follows a default summarization prompt, which varies by model. All of the defaults request a summary inside `<summary></summary>` tags containing the information needed to continue the task in a future context window. One of them tells Claude that the raw history may not be accessible later and will be replaced with the summary, then asks it to write down anything helpful, including the state, next steps and learnings.

Setting `instructions` would replace that default completely, so the team leaves it unset unless the summaries miss something.